**Limits on what project tags show in reports**

Project tags label claude.ai projects so that Claude Enterprise usage and cost reports can group spend by a code such as `CC-4410`. A tag change can take some hours to reach those reports. Coverage is limited as well: a project's tags count only for usage inside that project, and only in some Claude products. The Admin API that sets these tags is in beta for eligible organizations.